**The report builder's job in `/claude-api hillclimb`**

The report builder turns raw eval rows into derived numbers in `/claude-api hillclimb`, the loop that changes a Claude-powered app and reruns its eval each round. It recomputes aggregate statistics from `results.jsonl`, the file with one row per case per repetition, and it derives `trajectory/scores.tsv`, the case-by-round score table. The builder comes in a full and a lite form, and the full viewer additionally derives `cost_usd`. That leaves the eval runner with a narrow duty: recording per-case data such as `grade`, `model` and `usage`.